A buyer in procurement, who isn't a lawyer, decides to drop a vendor and wants to send notice before the window closes. She is asked whether she has talked to an attorney and wants to know why.

She has reached the gate in the renewal-tracker skill, part of the commercial-legal plugin in Anthropic's claude-for-legal repository. Before accepting or declining a renewal, which includes sending a non-renewal notice or letting an auto-renewal run past the cancel-by date, the skill tells Claude to read `## Who's using this` in:

```
~/.claude/plugins/config/claude-for-legal/commercial-legal/CLAUDE.md
```

If the Role there is Non-lawyer, Claude is to ask whether the user has reviewed the step with an attorney, since it either commits the company to another term or terminates the relationship. The skill's instruction is firm: "Do not proceed past this gate without an explicit yes."